# Support team memo: what an EFS approval lets a customer use

To new support staff: customers often ask what they get once Anthropic approves them for Enterprise Frontier Safeguards (EFS), which we offer through Claude Platform. The answer is recorded on the customer's user profile, in `programs.efs.features`. That field lists four features, and each has a `status` of `active` or `inactive`.

**Models.** `data_retention_exemption` lets the customer's traffic use models that normally require data retention.

**Review.** `human_review_exemption` lets their traffic use a workspace where Anthropic Human Review is turned off.

**Key and bucket.** The other two features concern resources held outside Anthropic's side of the arrangement, by either us (the platform) or the customer. With `cmek`, the traffic can use an encryption key held that way. With `storage`, it can use a bucket held that way.

When a customer asks about one of these, match the question to the feature:

| The customer asks about | Look at |
|---|---|
| A model that normally requires data retention | `data_retention_exemption` |
| A workspace with Anthropic Human Review off | `human_review_exemption` |
| An encryption key that we or they hold | `cmek` |
| A bucket that we or they hold | `storage` |

**Timing after approval.** For a customer that we marked for EFS, all four features usually become `active` within seconds of Anthropic's approval. It can take a few minutes, though. If someone writes in a minute after approval because `storage` isn't `active` yet, that delay is within the expected range. Ask an engineer to retrieve the profile again with `GET /v1/user_profiles/{id}` after a few minutes before treating it as a fault.